**The open-run limit of a session**

The open-run limit in Claude Managed Agents (beta) allows a session 10 workflow runs (executions of agent-written programs) open at one time by default. Idle runs occupy a slot just as running ones do. There is no cap on the total a session starts over its life. When the slots are full, the server refuses a new start, and both sides hear about it: the agent's tool call returns an error, while the client receives a `workflow_run.error` event with `error.type` set to `max_workflow_runs_error`.